Kwame is building a lookup tool for a bicycle repair shop's service notes. Claude is already connected to his LlamaIndex project for writing answers, and now he needs a second model to turn passages into vectors for his search index.

That second component is an embedding model. The Claude Cookbook notebook "RouterQuery engine" (March 1, 2024) pairs Claude Opus 5.5 with a HuggingFace embedding model, `BAAI/bge-base-en-v1.5`, loaded in Python through the `llama-index-embeddings-huggingface` package:

```python
from llama_index.embeddings.huggingface import HuggingFaceEmbedding
embed_model = HuggingFaceEmbedding(model_name="BAAI/bge-base-en-v1.5")
```

The argument here is `model_name`, whereas the LlamaIndex `Anthropic` class takes `model`, as in `Anthropic(model="claude-opus-5-5")`. The notebook then assigns the object with `Settings.embed_model = embed_model`, where `Settings` comes from `llama_index.core`. Kwame does likewise before creating his `VectorStoreIndex`.